**Voice shortcut** is a dropdown in Claude Desktop on Mac that controls the key for dictating to Claude through quick entry, the feature that opens Claude from any app. It offers three choices: enable Caps Lock for voice input, set a custom keyboard shortcut, or disable the shortcut entirely. Find it in **Settings > Desktop app**, or **Settings > System** under **This computer** in the older layout. Dictation needs macOS 14 or later.